Twenty Workspaces per page is what the Claude API returns from `GET /v1/organizations/workspaces`, the beta List Workspaces endpoint, when the caller states no page size. A caller who wants fewer round trips can raise the size as high as `1000`, and one who wants a single item at a time can lower it to `1`. The page size is passed as a number in the optional query parameter `limit`.